**Annotated session: reading a certificate date on a Helm MCP tunnel install named `tools-east` (Claude Enterprise)**

An engineer wants to know whether the server certificate of one Helm install of the tunnel stack is renewing automatically. The install uses the setup token certificate option.

The standard command assumes the Helm defaults for maintenance steps, which are `values.yaml` and the name `mcp-tunnel` unless a step says otherwise:

```bash
kubectl -n mcp-tunnel get secret mcp-tunnel -o jsonpath='{.data.tls\.crt}' | base64 -d |
  openssl x509 -noout -enddate
```

This install has another install name, `tools-east`, and that name replaces `mcp-tunnel` in each step and command:

```bash
kubectl -n tools-east get secret tools-east -o jsonpath='{.data.tls\.crt}' | base64 -d |
  openssl x509 -noout -enddate
```

*Result:* the date is 52 days away.

*Annotation 1.* The result is inconclusive. The daily renewal signs a new certificate only when 30 days or less remain, so it has had no reason to act. The engineer schedules a second check for when the printed date is under 30 days away. While renewal works, the date read from the install stays about 30 days away or more. A closer or past date means the certificate expired or didn't renew.

*Annotation 2.* On Helm, the `mcp-tunnel-cert-renew` CronJob runs the renewal (here, `tools-east-cert-renew`). The engineer adds an alert on its failed Jobs.

*Annotation 3.* Renewal signs with the install's certificate authority (CA) and needs no token, API call or restart of that install's proxy. It doesn't look at the CA's expiry date, so an Owner reads that on the tunnel's page in claude.ai. Other installs of the stack are checked separately.